**Memory in Chat (Claude Desktop on 3P)**

Memory in Chat in Claude Desktop on third-party (3P) consists of notes that Claude can read, add to and update. A conversation inside a project uses that project's memory, which the project's chats and tasks share. In Claude Desktop 20.3155.0 or later, a conversation outside a project uses the user's memory in the same three ways, and tasks outside a project share those notes. Memory is not used for conversations outside a project before version 20.3155.0 or in Claude for Government.